**Will a list of lap times in my PHP model be restricted to integers? It's an `array` of ints, for structured outputs with Claude.**

No, the schema won't restrict the elements. The Claude PHP SDK maps a PHP `array` property to the JSON Schema type `"array"`. In JSON Schema, the `items` keyword describes what each element looks like, and the SDK leaves it out when the elements are scalars, as with `int[]` or `string[]`.

```php
public array $lapTimes; // meant as int[]
```

The schema emitted for that property is the unconstrained form:

```json
{"type":"array"}
```

Nothing in it says "integer". An `items` schema is added in one case only: the element type is a nested class that implements `StructuredOutputModel`, and you declare it with `#[Constrained(itemClass: MyModel::class)]` or a `/** @var MyModel[] */` docblock.